Run-of-the-mill execution problems in a research project can be tackled by questioning a choice that has been treated as "sacred". The researcher goes through every fixed parameter with three questions: What if this floated? What alternatives exist? Which would be easier, faster or more informative? In Anthropic's Bio-Research plugin, this method takes a technique from Skill 4 of the scientific-problem-selection skill and uses it in a crisis. It appears in Skill 7, Problem Inversion Strategies, as Strategy 1, Unfix Parameters (In Crisis Mode).